**Pre-approving domains for Claude Code's Bash sandbox: where does the list go, and does `example.com` cover `www.example.com`?**

The list goes in `sandbox.network.allowedDomains` in `~/.claude/settings.json`, and no, a bare name doesn't cover subdomains. The entry `example.com` matches only that host. Subdomains such as `www.example.com` are matched by `*.example.com`. To allow sandboxed commands to reach both, include both entries:

```json
{
  "sandbox": {
    "network": {
      "allowedDomains": ["example.com", "*.example.com"]
    }
  }
}
```

Keep the list narrow. Whatever a sandboxed command reads, it can send to any host you've allowed, which is why broad hosts like `github.com` should stay off it.